**Q: I need to break "hook Claude up to a remote MCP server" into tickets for our sprint. What are the steps?**

Three tickets cover it, in this order:

1. Review the documentation for the specific server you want to use.
2. Make sure you have the authentication credentials that are needed.
3. Follow the server-specific connection instructions from the company that runs the server.

A remote MCP server is a server deployed by a company to give remote access to services and tools through the MCP protocol, and on the Claude API you reach it with the Anthropic MCP connector API. Add one check before the third ticket: confirm that you trust the server and have reviewed its security practices and terms.